**So my hobby project sorts book reviews, and the next step in the pipeline is code, not a person. What's the Claude feature called where the answer comes back in a format I define?**

You're looking for structured outputs. You supply a JSON schema, which describes the shape the JSON should have, and the feature makes Claude's response follow it. For the review sorter, you might write a schema with a title, a rating and a category, and your downstream code would then read a response in that shape. The schema is yours to provide; structured outputs on Claude Platform is the feature to reach for whenever the response needs a fixed, machine-readable form.